The Claude Haiku 3.5 model (`claude-3-5-haiku-20241022`) entered deprecation with an announcement from Anthropic on December 19, 2025. The deprecation notice preceded the model's retirement on February 19, 2026, after which requests on the Claude API returned an error. At retirement the model remained available on Amazon Bedrock and Google Cloud, and Anthropic recommended upgrading to Claude Haiku 4.5.